**The Claude Code ROI Measurement Guide: purpose, readers and scope**

The Claude Code ROI Measurement Guide is kept in the GitHub repository anthropics/claude-code-monitoring-guide. ROI stands for return on investment, and the guide's subject is measuring that return when a development organization adopts Claude Code. It takes the form of a walkthrough with four tasks: setting up telemetry (the collection of usage data), measuring costs, tracking productivity, and calculating ROI for Claude Code usage.

Its intended readers range from one person to a whole department. An individual developer can use it, and so can someone who manages a large engineering team. For both, the stated aim is to supply the tools and metrics needed to make data-driven decisions about AI coding assistance.

The material falls into five areas:

1. Telemetry setup provides the configuration for collecting data.
2. Cost analysis presents real usage patterns and pricing breakdowns across different plans.
3. Productivity metrics are the key indicators for measuring developer efficiency.
4. ROI calculations supply a framework for working out the return on investment.
5. Automated reporting covers the production of productivity reports.

Kashyap Coimbatore Murali wrote the guide. The repository's README describes its origin in one sentence: "This guide is based on real-world implementation experience." The README also asks readers who have additional insights or improvements to create an issue or a PR (pull request).